**Naming rules for a custom tool**

Between 1 and 128 characters is the allowed length for the name of a Managed Agents custom tool declared with the Anthropic Terraform provider. Letters, digits, hyphens and underscores are the characters the name may contain, and it also has to be unique. These rules apply to the `name` attribute under `tools.custom` in the `anthropic_beta_agent` resource, written in full as `tools.custom.name`.

```terraform
tools = [{ custom = { name = "check_stock" } }]
```